Pillow 11.3.0 is one of the third-party components named in THIRD_PARTY_NOTICES.md, the attribution file of Anthropic's GitHub repository anthropics/skills, which holds Anthropic's implementation of skills for Claude. The file places Pillow under the MIT-CMU License (HPND) and reproduces that license's text. Three copyright notices accompany the entry: Secret Labs AB for 1997-2011, Fredrik Lundh and contributors for 1995-2011, and Jeffrey A. Clark and contributors for 2010.